**`construct_variables_block(prompt_template)`**

`construct_variables_block` is a Python helper in the Claude Cookbook notebook "Generate synthetic test data for your prompt template" (August 16, 2024). It builds the "variables block" used in the prompt that asks Claude for test data. Each template variable found by `extract_variables` gets its own XML tag, with placeholder text inside.

```python
import re

def extract_variables(prompt_template):
    return set(re.findall(r"{{([^}]+)}}", prompt_template))

def construct_variables_block(prompt_template):
    """Construct a variables block for the synthetic test data prompt."""
    variables = extract_variables(prompt_template)
    output = ""
    for v in variables:
        output += f"<{v}>\n"
        output += f'[a full, complete, value for the variable "{v}". (You do not need to repeat the variable name inside the tags.)]\n'
        output += f"</{v}>\n"
    return output.strip()
```